While wiring an invoice-parsing app to Claude, a developer has a small helper program fetch the Idira identity token and drop it in a file. The question is whose name goes in the access rule: the app's or the helper's?

In the file-based setup for Idira Secure Workload Access (SWA), spiffe-helper requests the JWT-SVID (the short-lived identity token) from the SWA Agent, and SWA identifies spiffe-helper itself. The SPIFFE ID in the Workload Identity Federation rule on Claude Platform must therefore use the values for where spiffe-helper runs.

In Kubernetes, spiffe-helper is a sidecar in the app's pod, so use the pod's namespace and its Kubernetes service account. They go into the default template `spiffe://<trust-domain>/<node-group>/ns/<namespace>/sa/<service-account>`. The Kubernetes service account is a separate thing from the Anthropic service account that the rule targets.